**Can I send the TypeScript SDK's logs to winston instead of the console?**

*Our Node service writes everything through winston. The Claude client prints straight to the console, and I'd like it all in one place.*

Yes. The Anthropic TypeScript SDK (`@anthropic-ai/sdk`) writes to `globalThis.console` only as a default. Give the client your own logger through the `logger` option and the SDK's messages go there.

Most logging libraries work, including winston, pino, bunyan, consola, signale and @std/log. Here is the shape with pino:

```typescript
import Anthropic from "@anthropic-ai/sdk";
import pino from "pino";

const logger = pino();
const client = new Anthropic({ logger });
```

One exception: warnings about a deprecated model or `thinking` setting are written with `console.warn` even when a custom logger is set. If your logger turns out not to work, open an issue.